Rule R8, "Scope and defaults," is part of the English language arts (ELA) reference file of `k12-lesson-differentiation`, an agent skill in Anthropic's GitHub repository anthropics/k12-teacher-skills. When the teacher has not specified tier scope, R8 tells Claude to ask ONE combined question before generating anything. That question checks whether below / at / above grade-level are the right three tiers and asks about specific learner needs such as ELL (English language learner) levels or IEP (individualized education program) goals. It also says that UDL (Universal Design for Learning) defaults apply if there are none. When scope is already specified, Claude applies the defaults silently and proceeds.